**Design note: how much an MCP gateway may trust request headers**

SEP-2243, "HTTP Header Standardization for Streamable HTTP Transport", is a Model Context Protocol (MCP) proposal created on 2026-02-04. It mirrors fields of the JSON-RPC body into HTTP headers such as `Mcp-Method`, `Mcp-Name` and `Mcp-Param-{Name}`, so that load balancers, proxies and other intermediaries can route traffic without parsing the body. The SEP has Final status and is kept as a historical record; the current MCP specification holds the authoritative requirements.

*Origin of the values.* Header values come from tool call arguments, and an LLM or a malicious client may have influenced those arguments. For that reason the SEP says intermediaries and servers MUST NOT treat them as trusted input for security-sensitive decisions.

*Resource access.* A header such as `Mcp-Param-Region: us-west1` implies access to a specific resource, as a tenant ID would. Such values MUST be verified independently against the authenticated user's permissions before access is granted.

*Elevated privileges.* A header value MUST NOT be the only basis for granting elevated privileges unless the server side enforces rate limits and quotas.

*Order of checks.* Deployments SHOULD turn away requests with oversized or excessive headers early in the pipeline. The rejection belongs ahead of Base64 decoding and body parsing, which limits the denial-of-service risk from crafted payloads.

*Agreement with the body.* A server that processes the body also compares it with the headers. When `Mcp-Name: foo` arrives with `"params": {"name": "bar"}`, when `Mcp-Method: tools/call` arrives with `"method": "prompts/get"`, or when `Mcp-Method` is absent from a request whose body is valid, the server MUST answer with HTTP 400 and error code `-32001`. This comparison is separate from the permission check: matching values still need verification against the user's permissions.